**TRES Finance cost basis requests that go to the dashboard or an export**

Some requests are meant to be answered with a pointer to the TRES Finance dashboard, or with a suggestion to export the relevant cost basis report and analyze it offline. This applies to reallocating per wallet, inspecting the raw inventory queue, managing short positions or the loan queue, the internals of the calculation, and cost basis mapping in internal transfers. All five live in the backend without MCP GraphQL API exposure, which is why they are named as limitations in the tres-cost-basis skill of the TRES Finance plugin for Claude Code.